The decision matrix in the `build-mcp-server` skill (Anthropic's `mcp-server-dev` plugin) maps scenarios to a deployment model and a tool pattern for a Model Context Protocol (MCP) server. For wrapping a SaaS API it recommends remote HTTP deployment, whether the API is small or large. The tool pattern changes with size. A small SaaS API gets one tool per action. A large SaaS API with 50+ endpoints gets search + execute, in which the server keeps the full catalog internally and exposes two tools, `search_actions` to find matching actions and `execute_action` to run one by ID.